"Done." That was the whole report a university IT administrator got after an agent on Claude Sonnet 4.6 rewrote three backup scripts. The agent had been tuned for speed, and colleagues now can't tell what changed or why.

The setting to revisit is `effort`, the Messages API parameter that determines how many tokens Claude spends responding. On requests that use tools, it affects both the tool calls and the text around them. At a higher level, Claude Sonnet 4.6 might make more tool calls, explain its plan before taking action, give a detailed summary of its changes and write more comprehensive code comments.

Raise it under `output_config` on the request:

```json
"output_config": {"effort": "high"}
```

These behaviors are possible outcomes rather than promised ones, and higher levels spend more tokens than lower ones.